Yuki is writing a dashboard that labels the level at which each Claude spending cap is set for her manufacturing company. Her first draft throws an exception on any level it doesn't recognize.

In the Claude Enterprise Admin API (public beta, Enterprise plans with usage credits enabled), that level is the scope. It has four types:

- `user` carries `user_id`, matching IDs from the Admin API users endpoints.
- `seat_tier` carries a fully-qualified `seat_tier` such as `enterprise_standard` or `enterprise_tier_1`.
- `rbac_group` carries `rbac_group_id`, for organizations that manage limits by group.
- `organization` has no fields and is the organization-wide default.

```json
{ "type": "user", "user_id": "user_01AbCdEfGh" }
```

Her exception has to go. `scope.type` is an open string and more types may be added, so clients should treat unknown values as opaque and fall through rather than fail.